**Organization advice from the plugin-structure skill**

The plugin-structure skill in Anthropic's plugin-dev plugin recommends logical grouping and documentation when organizing a Claude Code plugin. Related components belong together, for example test-related commands, agents and skills, and `scripts/` should have subdirectories for different purposes. README files go in three places: the plugin root (overall purpose and usage), component directories (specific guidance) and script directories (usage and requirements).